**Does my client need a separate error parser for the Access Transparency log's tile and checkpoint routes? Also, which failures are worth retrying?**

One parser covers them. All six endpoints of Anthropic's transparency log (beta), text and binary ones included, return errors in the standard Compliance API JSON envelope.

On `429`, honor `retry-after`; these endpoints share the Compliance API's rate limit for each parent organization. On `503`, the log is temporarily unavailable, so retry with backoff.

A `400` calls for a fix. Causes include an unknown query parameter and an invalid value for one of the endpoint's own parameters. It also occurs when the Compliance API is enabled for your organization but not for its parent, and the key covers the whole parent organization.